**Advisor tool: what the advisor's transcript contains**

The advisor tool (beta, Claude API) gives its advisor model a transcript from the executor, the model doing the task. That transcript includes the developer's system prompt, the tool definitions, earlier turns and tool results, and the text the executor has written so far in the current turn. Developers should not rely on the advisor seeing the executor's thinking blocks. A plan that appears only in thinking might not reach the advisor.